**What a PKCE authorization request to Zoom may reveal**

To keep the app's secret unexposed, a Zoom authorization request under PKCE (Proof Key for Code Exchange) sends a hash and a method name, never the secret itself. The hash is `code_challenge`, and the method is `code_challenge_method=S256`. The secret first leaves the app at the token exchange that follows. As the Zoom plugin's PKCE guide in Anthropic's knowledge-work-plugins repository warns ("Don't send verifier during auth!"), the value to keep out of that URL is `code_verifier`.

```javascript
authURL.searchParams.set('code_challenge', challenge);
authURL.searchParams.set('code_challenge_method', 'S256');
```